Among the optional properties of a Claude API tool definition, `allowed_callers` is the array that states who may invoke the tool. When it is absent, the API applies `"direct"`, which permits the model itself to call the tool by emitting a `tool_use` block. Omitting the property therefore has the same effect as writing this line in the definition:

```json
"allowed_callers": ["direct"]
```

The MCP connector's `mcp_toolset` entry and the wait tool (`wait_20261101`) don't take the property. The computer use and browser use toolsets, `computer_toolset_20260801` and `browser_toolset_20260801`, take it only with the value shown above.